`recording.completed` is a Zoom WebSocket event documented in the WebSockets event reference of the Zoom plugin, a partner-built Claude plugin kept in Anthropic's knowledge-work-plugins GitHub repository. According to that reference, the event is triggered when a cloud recording has been processed and is ready for download. It belongs to the recording events, alongside `recording.started` and `recording.stopped`, which mark the start and stop of cloud recording rather than the availability of the finished files.